Tracing, prompt management and evaluation are the three jobs handled by Langfuse, the open-source LLM engineering platform. Developers who use Claude Code and want to integrate with that platform directly can do so through a plugin that packages skills for the purpose. It appears in the Claude plugin marketplace on claude.com under the name Langfuse.